Nobody at the wine-subscription company wants to change the model behind its tasting-note generator, which has been tuned around `claude-sonnet-4-6`. The storefront now needs each note as JSON with set keys, and the developer fears that this forces an upgrade to a newer generation.

It does not. Structured outputs, the Claude Platform feature that makes Claude's response follow a JSON schema sent with the request, support `claude-sonnet-4-6`. Six Claude 4-series models support the feature:

- Opus: `claude-opus-4-8`, `claude-opus-4-7`, `claude-opus-4-6`, `claude-opus-4-5-20251101`
- Sonnet: `claude-sonnet-4-6`
- Haiku: `claude-haiku-4-5-20251001`

Two of these IDs end in a date suffix: `claude-opus-4-5-20251101` and `claude-haiku-4-5-20251001`. In the Python SDK, the developer calls `client.messages.parse` with `model="claude-sonnet-4-6"`, passes a Pydantic class for the note as `output_format`, and reads `response.parsed_output`.